A vendor sells a code-review bot that customers run on whichever cloud they prefer. Its refusal-retry module has grown a lookup table that chooses a different beta header for each cloud, and every new deployment adds another row.

The module uses fallback credit, a beta Messages API feature: a refused request returns a token that makes a retry on another model cheaper, because content read from the first model's cache is billed at the read price. The header table can shrink to one constant. Both `fallback-credit-2026-07-01` and the earlier-dated `fallback-credit-2026-06-01` are accepted wherever the feature is supported: the Claude API, Claude Platform on AWS, Amazon Bedrock, Amazon Bedrock (bedrock-runtime), Microsoft Foundry, and Claude Models on Google Cloud in both its Anthropic managed and Google managed forms.

The vendor sends `fallback-credit-2026-07-01` everywhere, on first requests and retries alike. Supported models differ by platform, so that check stays per cloud.